A dental hygienist opens a letter from the state body that issued her license and learns that it has opened a matter concerning her. She does not know how long she has to answer or how a reply should be laid out. The BoardWise MCP connector for Claude is aimed at this position. An MCP connector links Claude to an outside tool, and BoardWise guides licensed professionals facing state board matters. It helps them understand deadlines, navigate their situation, and draft structured response letters tailored to their jurisdiction. Anthropic listed BoardWise among the public-service connectors in its "Claude for the legal industry" release, and it is one of four organizations whose free and low-cost tools Claude users can reach through MCP connectors.